`joinMeetingWithRetry` is a C++ function that the Zoom plugin's Linux transcription bot guide (anthropics/knowledge-work-plugins) offers as a production pattern for retrying meeting joins. By default it makes up to 5 attempts and sleeps 60000 milliseconds (60 seconds) between them. It skips the sleep after the last attempt, and it returns false when every attempt has failed.

```cpp
bool joinMeetingWithRetry(int max_attempts = 5, int retry_interval_ms = 60000)
```

The pause is guarded by a check on the attempt number:

```cpp
if (attempt < max_attempts) {
    std::this_thread::sleep_for(std::chrono::milliseconds(retry_interval_ms));
}
```